When a request about Salesforce event data falls outside the purpose-built tools for reporting, events, attendees, forms or email, Claude has two general tools to fall back on: an object-describe tool and a SOQL query tool. SOQL is the query language of Salesforce, and here it is restricted: only SELECT queries are allowed, and a LIMIT is enforced. Blackthorn labels this pair the "escape hatch" of Blackthorn Forge MCP.